For pre-rule notices, the reg-feed-watcher skill in the regulatory-legal plugin of Anthropic's claude-for-legal repository logs comment deadlines to `~/.claude/plugins/config/claude-for-legal/regulatory-legal/comment-tracker.yaml`. An Advance Notice of Proposed Rulemaking is recorded with `item_type: ANPR`, and a Request for Information with `item_type: RFI`, so the downstream tracker can tell them from compliance gaps. They are routed to the comment tracker, not the gap tracker. The `gap-surfacer` skill uses the `comment-decision` `gap_type` for them, or declines to ingest them if the team routes them separately.